Ana tests a research agent on questions whose answers are lists, such as several countries or film titles. Her string-matching script marks correct answers wrong over small wording differences and gives no penalty when the agent pads its list with extras.

The Claude Cookbook's agentic search harness for the Messages API scores DeepSearchQA-style questions with a model-as-judge F1 grader, meaning that a Claude model evaluates the answer. The grader sees the question, the gold (correct) answer and the text extracted from the agent's `<result>` tag. It reports which gold items were found and which extra items appeared outside the gold set. Precision, recall and F1 are computed from that report.

In Python, the harness's `grade_response()` helper handles the parsing and arithmetic:

```python
GRADER_MODEL = "claude-opus-4-6"
grade = grade_response(client, GRADER_MODEL, SAMPLE_QUESTIONS[0], result["text"])
print(f"precision : {grade['precision']:.2f}")
print(f"recall : {grade['recall']:.2f}")
print(f"F1 : {grade['f1']:.2f}")
```